**So here's my situation: a research job on the Claude API has to comb through hundreds of articles, and paying top-model prices for all that reading hurts. Could one model run the show while cheaper ones grind through the pile?**

Yes, and that arrangement is a common multimodel pattern on Claude Platform. One model acts as the orchestrator, and it delegates the bulk work to worker models that cost less. For your job, the orchestrator would hand out the article reading, and the workers would process it.

Multimodel strategies pair a lower-cost model with a frontier model so that most tokens fall under the lower rate. Claude Haiku 5.5 is worth testing as a worker: it is the suggested starting model for the lowest latency and price, and subagent tasks are among its example use cases.